**Q: I want to change the parameters of a chart tool in the copilot-kit-ag-ui quickstart. So I edit `agents/financial-assistant.md` and re-provision the agent?**

A: No. In the copilot-kit-ag-ui quickstart (anthropics/claude-quickstarts), the visual tools are not put on the agent in `agents/financial-assistant.md`. Their contracts live only in `server/src/vizTools.ts`, so that is the file to edit.

Re-provisioning is unnecessary because of how the tools reach the Claude Managed Agent. The `@ag-ui/claude-managed-agents` adapter registers them on each session as tool overrides, merged with the agent's own toolset. A change to a tool contract therefore never requires provisioning the agent again.